Marking an upload as plain text looks the same whether the bytes come from disk or from a variable. When a PHP program prepares a file for the Claude Files API with the Anthropic PHP SDK (0.43.0 or later, no beta header), the value `'text/plain'` is supplied while building the `FileParam`. `FileParam::fromResource()` and `FileParam::fromString()` each take it under the named argument `contentType:`.

```php
use Anthropic\Core\FileParam;

$a = $client->files->upload(
    file: FileParam::fromResource(fopen('upload_me.txt', 'r'), contentType: 'text/plain'),
);
$b = $client->files->upload(
    file: FileParam::fromString($content, 'report.txt', contentType: 'text/plain'),
);
```